**Quick one: when Claude declines a request over the API, do we pay for it?**

Sometimes you do. A declined request comes back with `stop_reason: "refusal"`, and some of those refusals are billed, so you can't book them all as free. What to do about it depends on volume. Count how many of your application's responses end with that stop reason. If the share is meaningful, size the cost of refusals as a separate line item in your cost profile, so it doesn't disappear into the total. You need the `stop_reason` value to do this, since input and output token counts alone don't tell you which responses were refusals.